Claude Haiku 5.5 sub-agents, in the sample output of the Claude Cookbook recipe "Using Haiku as a sub-agent" (published March 13, 2024), convert Apple's table-heavy earnings PDFs into Markdown tables. The tables set the current quarter beside the prior-year quarter and add $ Change and % Change columns. One row of the Q2 FY2023 extraction lists total net sales of $94,836 million against $97,278 million, a change of $(2,442) million or (2.5%). That Q2 extraction also contains year-to-date tables covering six months.